Two logins are needed by a marina's berth-planning agent. One is for the harbor calendar, reached through an MCP server, and the other is a tide-data key that a script reads from an environment variable. The developer's prototype pastes both into a setup file beside the script.

Vaults in Claude Managed Agents (beta) replace that file. A vault holds secrets outside the sandbox, where the agent's code runs, and treats the two kinds differently. The calendar login is an MCP credential: it never enters the sandbox, and it is limited by the MCP server URL it is for. The tide key is an environment variable credential: the script finds a placeholder in the variable, not the real value. Neither arrangement narrows what a key is permitted to do, so set those permissions at the service that issued it.